**`github_installation_permissions` marks a repository change**

`github_installation_permissions` in the `updated_fields` of `ccr_agent_proxy_profile_updated` means that a Claude Tag Bundle's repositories changed. The Activity Feed event's `github_access_changes` field has one item per GitHub organization whose access changed. Repositories that gained or lost write access are named in `repos_added` and `repos_removed`, with GitHub IDs in `repo_ids_added` and `repo_ids_removed`. An added or removed `owner/*` entry lists none of them. Read `access_mode` and `previous_access_mode` instead, where `all` means `owner/*`. The Claude Tag API is in beta, for Claude Enterprise organizations only.